WP Repo Standard, a plugin in the Claude marketplace, includes four components: adopt, assets, new and submit. As its listing describes them, adopt brings an existing WordPress plugin or theme repo up to the wordpress-plugin-boilerplate standard, and assets makes or refreshes a plugin's directory images. The new component starts a plugin from the boilerplate, while submit prepares a plugin or theme for the WordPress.org directory and sees it through review.